**Q: Max number of seats, teams and classifiers in a Claude Approvals policy?**

In `.claude/approvals.yml`, `seats` says who has to approve, either as a number or as sets such as `{ count: 1, from: [acme/security] }`. These count limits apply:

| What | Limit |
| :- | :- |
| `seats` as a number, or a set's `count` | 16 |
| Sets in one `seats` | 8 |
| Sets under `resolution` | 16 |
| Teams in one list, or across all sets of one `seats` | 10 |
| Names under one `use` | 8 |
| Custom classifiers named in a file | 16 |
| Different classifier runs a file asks for | 32 |

Exceeding any of them makes Claude Approvals refuse the policy file. The team limit adds up across sets, so spreading teams over several sets in one `seats` doesn't raise it.